# Tutorial: Moving Repeated Guidance out of the Prompt (Python)

A developer keeps pasting the same spreadsheet advice and reporting conventions into every conversation with a finance agent. In Claude Managed Agents (beta), skills remove that repetition: they are reusable resources that load on demand, and the agent uses them automatically when they are relevant to the task.

**Step 1: Name the pre-built skill.** Anthropic supplies skills for common document tasks, and you refer to them by name. Excel work uses `{"type": "anthropic", "skill_id": "xlsx"}`. The names `"docx"`, `"pptx"` and `"pdf"` cover Word, PowerPoint and PDF.

**Step 2: Look up the ID of your own skill.** The reporting conventions become a custom skill, created through the Skills API. Its reference has `"type": "custom"`, and its `skill_id` is the ID that the Skills API assigned, such as `"skill_abc123"`. A skill name doesn't belong in that field for custom skills.

**Step 3: Pass both to the Python SDK.** The `skills` keyword argument takes a list of dicts:

```python
agent = client.beta.agents.create(
    name="Financial Agent",
    model="claude-opus-5-6",
    system="You are a financial analysis agent.",
    skills=[
        {"type": "anthropic", "skill_id": "xlsx"},
        {"type": "custom", "skill_id": "skill_abc123", "version": "latest"},
    ]
)
```

**Step 4: Decide on versions.** Both entries above resolve to the latest version. The custom entry says so explicitly, and the `xlsx` entry gets `"latest"` by default because it omits the field. Either kind of reference accepts a specific version number in place of `"latest"`; the field isn't reserved for custom skills.

Agent creation uses the `managed-agents-2026-04-01` beta, while the Skills API is out of beta and needs no beta header.